Two bug tickets sit in a freight customs tool's tracker, assigned to different engineers. One reports a 400 response reading `Schema is too complex for compilation.` The other reports a declaration-form request that dies after about three minutes. The second engineer proposes raising the HTTP client's timeout.

The tickets can be merged. With structured outputs, the Claude API compiles JSON schemas and limits how complex they may be. The 400 error appears when the combined complexity of a request's schemas exceeds internal limits on compiled size. The three-minute failure matches the 180-second compilation timeout, which the API itself enforces as a final limit and which very large compiled results might reach.

For either one, the fix is to reduce the schema's complexity. Features that can inflate the compiled result include optional parameters, union types, nested objects and the number of tools. Limits partly differ on Claude 5.5 and earlier models.